# Version check: why a Claude Code variable behaves differently across machines

When one environment variable works on a colleague's machine and not on yours, compare Claude Code versions first. Some variables have a minimum version, and some defaults changed between releases.

**v2.1.217.** This is the minimum for both `CLAUDE_CODE_MAX_CONCURRENT_SUBAGENTS` and `CLAUDE_CODE_MAX_SUBAGENT_SPAWN_DEPTH`. In v2.1.217 and v2.1.218, the spawn depth, meaning the subagent layers permitted below the main conversation, defaulted to 1. On those two versions a subagent couldn't start its own subagents unless you raised the limit.

**v2.1.219.** The spawn depth default rose to 3.

**v2.1.346.** From this version, `CLAUDE_CODE_IMAGE_THUMBNAILS` controls image thumbnails in fullscreen rendering. It concerns Ghostty and Kitty, where `1` shows the thumbnails and `0` hides them.

**v2.1.349.** Before this release, the default number of subagents that could run at once in a session could be as low as 20. The default on your machine is now 64, dropping to 32 with 4 GB of memory or less, and the Agent tool refuses to spawn another subagent once that many are running. Two up-to-date machines can therefore differ by memory alone. To override the default, give `CLAUDE_CODE_MAX_CONCURRENT_SUBAGENTS` a positive whole number in plain digits, since it ignores anything else.

**v2.1.361.** `CLAUDE_CODE_INSTALL_SKIP_PATH` needs this version or later. At `1`, neither the installer nor `claude install` adds `~/.local/share/claude/bin` to `PATH` in shell startup files, or to the user `PATH` on Windows. Timing matters as well as version, because the variable has to be set in your shell before you install.